Anthropic's consumer products and data deletion

Anthropic's consumer products include Claude Free, Claude Pro and Claude Max. Claude Code also falls in this group when it is used by an account on one of those plans. Data deletion for consumer products is addressed in separate guidance. The guidance for Claude Team and Enterprise plans is about commercial products, such as Claude for Work and the Anthropic API.